**Review comments on a plan for a Claude cost-reduction search**

The plan under review aims to lower the cost of a Claude-powered app while holding quality, using an eval over several rounds. Its draft reads:

> Objective: maximize eval score. Each round, change model and prompt together. Pick winners on the "test" split and report the last round's test score. Scoring retries a failed case and passes it if either attempt succeeds.

**Objective.** Cost is missing, and an optimizer pursues exactly what is registered. A quality-only climb in one measured search drove cost per deliverable up 75%. For a goal of cost subject to quality, the adoption gates are the objective: a quality band around the incumbent's held-out score, a cost margin the candidate must beat, and evidence that the predicted mechanism appeared. Add them to the plan sign-off.

**Levers.** Changing model and prompt in the same round hides which change caused the result. Move one axis per round and keep the comparison arm frozen.

**Splits.** The "test" split picks winners, so it is a selection set whatever its name. Pre-register confirm runs for the headline, and plan for shrinkage from train to holdout.

**Retries.** Turn off the either-attempt auto-retry scoring. No arm's result should be believed while it is on.

**Predictions.** Require each round's proposal to give, for every cell (configuration), a point estimate and an 80% interval on score and on cost, along with named falsifiers. Check outcomes against those intervals afterward, and shift and widen them after misses.